Because `false` is the default for the boolean filters of a TRES Finance ledger link, a filter that is off is simply left out, and `=false` is never written for it. A filter that is on appears with `true`:

```
?showSpam=true&missingFiat=true
```

Besides the two shown, the rule applies to `failedTransactions`, `nonTaxableType`, `missingCostBasis`, `internalTransactions` and `ignoreFee`. It is one of the URL-building instructions in tres-ledger-link, a skill of the TRES Finance plugin for Claude Code.